An agency runs chatbots for several retail clients, each on a different Claude model, and keeps a single shared prompt checklist. One client has just moved to Claude Mythos 5.1, and nobody can find a guide with that name in its title.

Claude Platform has a separate prompting guide for each of these models, describing where it behaves differently:

- Claude Fable 5.2, Fable 5.1 and Fable 5
- Claude Sonnet 5.6, Sonnet 5.5 and Sonnet 5
- Claude Opus 5.6, Opus 5.5, Opus 5 and Opus 4.8
- Claude Haiku 5.5

The Mythos models share the Fable guides by version: the Fable 5.2 guide also applies to Claude Mythos 5.2, Fable 5.1 to Mythos 5.1, and Fable 5 to Mythos 5. For this client the agency needs "Prompting Claude Fable 5.1". The recommended order is the model's guide first, then the general techniques.